# Four mistaken assumptions about coverage on Claude in Microsoft Foundry

Anthropic's data handling arrangements for Claude calls through Microsoft Foundry have limits. Each assumption below stretches an arrangement past one of them. ZDR means zero data retention, and Legacy ZDR is the arrangement that eligible Foundry customers can request.

**"One of our subscriptions has it, so the company has it."** ZDR on another Azure subscription does not carry over, and neither does ZDR on a Claude Console organization. Anthropic has to enable Legacy ZDR for the specific subscription in use.

**"Once it is enabled, every feature falls under it."** Legacy ZDR covers the features that Anthropic's feature eligibility table marks as eligible, and it has a list of exclusions. Foundry's feature support list shows which of the eligible features Foundry offers.

**"It settles retention for every model too."** Covered Models are models that require 30-day data retention unless the customer qualifies to use them with zero data retention. A subscription with Legacy ZDR still needs its owner to ask the Anthropic account team about qualifying. Customers who use these models on Foundry with 30-day retention follow the support article "Data retention practices for Covered Models", not the Claude Console steps.

**"HIPAA readiness extends to our coding sessions."** HIPAA readiness is the arrangement for organizations that handle protected health information (PHI). Claude in Microsoft Foundry is an eligible service when the requirements are met, but Claude Code through Foundry is not covered. PHI has to stay out of those sessions.